**Two memory stores, one of them off limits for edits**

A language-tutoring app attaches two memory stores to each session: learner notes that the agent updates, and a curriculum attached with `access: "read_only"`. The self-hosted worker keeps a local copy of each under `/mnt/memory/<store>/`, outside the working directory. The developer is drafting code to register those paths one by one.

That code is unnecessary with `EnvironmentWorker`, the SDK helper for Claude Managed Agents (beta, header `managed-agents-2026-04-01`) that handles polling, setup and tool runs. It adds the session's memory store directories to the `AgentToolContext` option `allowed_roots` (TypeScript: `allowedRoots`; Go: `AllowedRoots`), so the file tools can reach them. It also adds read-only stores' directories to `read_only_roots` (TypeScript: `readOnlyRoots`; Go: `ReadOnlyRoots`), where `write` and `edit` refuse paths.

Learner notes are therefore editable and the curriculum is guarded, for file tools only. `bash` is not constrained.